**Editing conversation history that contains thinking blocks**

Code that rewrites a system prompt, alters the tools, or modifies earlier messages in an ongoing conversation might work on Claude Opus 5.5 and still fail on Claude Opus 5.6. The Claude API verifies that everything preceding a returned thinking block, which holds reasoning from a previous response, is unchanged. For Messages API requests to Claude Opus 5.6, the default result of failing that verification is a 400 error described as "bound to a different conversation."